**`tool_result` blocks in the orchestration-mode main loop**

A `tool_result` block answers one `tool_use` block, matched through `tool_use_id`. The main loop of the Claude API orchestration-mode example (Anthropic Python SDK, `claude-opus-5-6`) builds one for every call in a response and sends them all in a single user message. A tool name the loop doesn't recognize yields `unknown tool: <name>` with `is_error` true. The loop runs at most `MAX_MAIN_TURNS` iterations per user turn.

```python
# inside the loop over tool_use blocks
tool_results.append(
    {
        "type": "tool_result",
        "tool_use_id": block.id,
        "content": output,
        "is_error": is_error,
    }
)

# after the loop
self.messages.append({"role": "user", "content": tool_results})
```